**Server tools and automatic cache writes**

Server tools on the Claude API, such as web search, automatically insert a prompt-cache write after their tool results. The write has a 5-minute TTL (time to live), and it happens when the request already uses prompt caching. As a result, tokens get written at a position where you placed no `cache_control` marker. This is expected behavior and is not an invalidator, meaning it is no sign that a change broke the cached prefix.